The dashboard for a ferry operator's timetable assistant tracks uptime and response speed, and both look healthy. It shows nothing about what Claude actually says, or about the one visitor who returns every evening with new tricks to make it discuss something other than sailings.

For a non-promptable offering on Claude Platform, one that depends on limits the product enforces, monitoring the limit is an ongoing guardrail with two parts. The first is watching for replies that go past the limit, so the developer adds a view that flags answers outside ferry schedules. The second is acting on persistent attempts: throttle or block people who repeatedly try to get around the limit. The evening visitor fits that description, so the app can slow that account down or shut it out. If flagged replies reveal a gap that can't be fixed promptly, the offering should be treated as promptable.